**Decision guide: how much structure does a Claude vision prompt need?**

Prompt engineering carries over from text to images unchanged. Guidelines, analysis steps and one-shot or multi-shot examples (one or several solved cases shown before the real one) can all dramatically increase Claude's vision accuracy. The cases below come from the Claude Academy course "Claude with Amazon Bedrock".

**The answer must be an exact number.** Avoid a bare question such as "How many marbles are in this image?" In the course's example, Claude reported 13 marbles for a photo that held 12, and a step-by-step prompt produced the correct 12. Such a prompt has two stages. Claude first picks out every unique object one at a time and gives it a number. It then verifies the total with a second method, for instance starting at the bottom-left corner and moving row by row from left to right.

**The answer is a judgment built from several observations.** Write a detailed, structured prompt with specific analysis steps. Automated fire risk assessment is the model case: an insurance company gives Claude high-resolution satellite imagery instead of dispatching inspectors to every property. Asking only for an assessment leaves the method unstated. A structured prompt walks Claude through what to examine: branches that overhang the residence, dense and close-packed trees near it, access routes that are difficult for emergency vehicles, and the overall density and spacing of trees.

**A correctly analyzed image is already available.** Include it as an example, along with its analysis, ahead of the image that needs an answer.